Fax.Plus is a plugin listed in the Claude marketplace at claude.com/marketplace/plugins/fax-plus. Its tagline reads "Send and receive faxes securely from Claude," and the listing describes it as bringing secure, cloud-based fax to Claude. Once the plugin has been added through the listing's Add to Claude button, faxing works in both directions: a user can send outgoing faxes and view incoming ones from inside Claude.